Last spring the owner of a catering company spent a whole evening studying a public contract before deciding to pass. This spring the same notice is back, and he cannot remember why he walked away.

The grant-rfp-writer skill in Anthropic's Small Business plugin guards against that repeat work through its pipeline record, a single list of every opportunity ever touched, each with a state. One state is No-bid, which means declined, with the reason recorded. The skill's reference file `opportunity_sources.md` calls the no-bid reasons the most valuable column in the table.

Its argument is that nearly every solicitation recurs annually. With the reasoning already written down, the file says, next year's decision takes ninety seconds instead of an evening. The caterer's fix is to mark each declined opportunity No-bid and write down why.